If a Claude API request with `thinking: {type: "between_tools"}`, which turned thinking off on Claude Sonnet 5.5, starts returning a 400 after an upgrade, that is expected on Claude Sonnet 5.6, which always thinks. The same move lowers default effort from `high` to `medium`. Rates stay put for this current Sonnet: $2 per million input tokens, $10 per million output tokens and $0.10 per million cache-read tokens. The context window is 1M tokens and output tops out at 128K.